The official monday MCP connector serves as the foundation for a plugin in the Claude marketplace that handles CRM work in plain language. That plugin is monday CRM. Anyone asking what underlies its pipeline building, board health audits and deal updates has the answer in its listing on claude.com, which names the official monday MCP connector as what the plugin is built on.